**Q: I'm planning a big research job in the Claude Code terminal. If I split it across several subagents, each one gets its own search allowance, right?**

No, they share one allowance. An interactive Claude Code terminal session is limited to 200 calls of the WebSearch tool. Searches made in the main conversation count toward that number, and so do searches made by subagents, the helpers Claude spawns with their own context window to handle a task.

A parallel research fan-out therefore draws on the same 200 calls as everything else in the session. If five subagents each make 30 WebSearch calls, they use 150 of them. To raise the cap, set the `CLAUDE_CODE_MAX_WEB_SEARCHES_PER_SESSION` environment variable to a positive whole number, such as `500`.